**Q: How do I keep a simple history of the shell commands Claude Code ran successfully?**

Add a `PostToolUse` hook that matches only the `Bash` tool:

```json
{
  "hooks": {
    "PostToolUse": [
      {
        "matcher": "Bash",
        "hooks": [
          {
            "type": "command",
            "command": "jq -r '.tool_input.command' >> ~/.claude/command-log.txt"
          }
        ]
      }
    ]
  }
}
```

Claude Code fires `PostToolUse` after a command succeeds, so this log records successful commands. The hook receives the event data as JSON on stdin, where `tool_input.command` holds what ran. The `jq -r '.tool_input.command'` part pulls out just the command string, and `>>` appends it to `~/.claude/command-log.txt`. Because the matcher is `"Bash"`, calls to other tools such as `Edit` or `Read` add nothing to the file.